Your own manual edits, and edits from another session, are at risk when they land in a file that Claude also changed with its file editing tools in the current Claude Code conversation. Anything added to that file after the checkpoint you select can be lost, while files those tools never touched are left alone. Protect the work yourself first, with a commit or a copy of the file, and only then restore code through `/rewind`.